To reproduce a bug, a developer at a fitness-plan app copies a stopped Claude turn from production and tries to continue it from a staging setup. Staging runs in another workspace, and the attempt can't use the saved token.

This follows from the token scope in Resumable Messages (beta, header `resumption-2026-10-08`), the feature that continues a stopped turn with a resumption token. A token is usable only by the organization and workspace that received it. An `available_on_other_model` token has a further restriction, since it is bound to the platform as well.

On Amazon Bedrock, for both `bedrock-mantle` and `bedrock-runtime`, the AWS account stands in for the organization and workspace, so a token belongs to the account that received it. The developer can either resume from the production workspace or start a new turn in staging and resume with the token returned there.